**Q: I'm scripting a bulk rewrite of our stored Claude MCP connector payloads from `mcp-client-2025-04-04`. Which server fields can the script leave alone, and does the token move into `tools` too?**

The token stays put. All four connection fields in an `mcp_servers` entry carry over unchanged: `type`, `url`, `name` and `authorization_token`. What your script removes from the entry is `tool_configuration`, whose settings move to a new `mcp_toolset` object in `tools`. Copy the server's `name` into that object's `mcp_server_name`, because the matching value ties the toolset to its server:

```json
"mcp_servers": [{
  "type": "url",
  "url": "https://mcp.example.com/sse",
  "name": "example-mcp",
  "authorization_token": "YOUR_TOKEN"
}],
"tools": [
  {"type": "mcp_toolset", "mcp_server_name": "example-mcp"}
]
```

The script should also change the beta header to `mcp-client-2025-11-20`, the documented migration target for this beta Messages API feature.